A participant with a major deviation from the protocol may be left out of the per-protocol (PP) analysis population, though exclusion is stated as a possibility and not a certainty. On the operational side, a deviation's cause is investigated, action is taken so that it does not recur, potential deviations are addressed before they happen, and rates are tracked to reveal systemic issues. Root cause analysis, corrective action, preventive action and trend monitoring together make up deviation management in Anthropic's clinical-trial-protocol skill, which produces preliminary protocols.